A token can conform fully to SPIFFE's JWT-SVID spec and still lack what Anthropic needs for Workload Identity Federation with the Claude API. Anthropic asks for two claims beyond those the spec guarantees, `iss` and `iat`, and any SPIFFE issuer must be set up to include them in its signed JSON Web Tokens. On SPIRE, the open-source reference implementation, only one of the two takes configuration: `iat` is added automatically, and the `iss` value is whatever SPIRE Server has in its `jwt_issuer` setting.